On Claude Platform on AWS, Terraform may warn about an OpenTelemetry destination's workspace list and fail to notice when that list changes. This happens when Terraform lacks the action required to read the list. For the Anthropic Terraform provider's `anthropic_beta_telemetry_destination` resource, whose `workspaces` argument says which workspaces the destination covers, the action in question is `ListAccountTelemetryDestinationWorkspaces`.